**Crunchbase MCP only reports what has already happened to a company, correct?**

No, it also looks ahead. Crunchbase MCP, the Claude marketplace listing from Crunchbase, provides forecasts of what a company is likely to do next. The examples Crunchbase gives are funding, acquisition, IPO, growth, shutdown and headcount cuts, so the forecasts cover setbacks as well as good news. Alongside these it supplies an estimated current valuation. The two differ in time frame: the forecasts concern a company's likely next moves, while the valuation is an estimate of what the company is worth now.